Students feeling heard and receiving excellent modeling of responses are two benefits that Chief AI Scientist Ran Liu attributes to an AI tutor's ability to understand children and reply appropriately. Liu said teachers are amazed by that ability. The remarks, made in Anthropic's case study on Amira Learning's use of Claude, refer to the company's reading technology, Amira.